Why might `client.Messages.New()` in the Anthropic Go SDK give up on a 5xx response at once, or repeat a request whose status isn't on the usual retry list? For most methods, a response header can settle the question in place of the status code, and the SDK obeys it whether it reads `true` or `false`. That header is `x-should-retry`. Some create methods are the exception, because their retries are limited to fewer cases.